A customer service chat for a bank lets supervisors redact typos from an agent's earlier messages, and the team cannot give that up. After moving to Claude Sonnet 5.6, those conversations fail with a 400 error, because the API checks that nothing before a returned thinking block has changed.

For an edit that can't be avoided, the Messages API has an escape hatch. Send the `thinking-binding-controls-2026-08-01` beta header and set `prefix_mismatch_behavior` to `"drop_block"`, keeping it until that conversation ends. Java and PHP call the field `prefixMismatchBehavior`; C# and Go call it `PrefixMismatchBehavior`.

```json
{
  "model": "claude-sonnet-5-6",
  "max_tokens": 16000,
  "thinking": {
    "type": "adaptive",
    "block_binding": { "prefix_mismatch_behavior": "drop_block" }
  },
  "messages": [{ "role": "user", "content": "..." }]
}
```

This setting is a stopgap only, since dropped blocks can push output tokens up.